When a student books a music lesson through Olena's app, a scheduled video call should appear in the instructor's own Zoom account. The instructors have already connected their accounts, and Olena needs the request that makes the call.

"Building a SaaS App with Zoom OAuth Integration", a guide in the partner-built Zoom plugin for Claude in Anthropic's knowledge-work-plugins repository, creates a meeting on a user's behalf this way:

```javascript
const meeting = await axios.post(
  'https://api.zoom.us/v2/users/me/meetings',
  {
    topic: req.body.topic,
    type: 2, // Scheduled meeting
    start_time: req.body.start_time,
    duration: req.body.duration
  },
  {
    headers: { Authorization: `Bearer ${req.zoomToken}` }
  }
);
```

The POST goes to `https://api.zoom.us/v2/users/me/meetings` with `topic`, `start_time`, `duration` and `type: 2`, which means a scheduled meeting. The `Authorization` header carries that user's access token as a Bearer token; here `req.zoomToken` holds it. The guide refers to the plugin's `zoom-rest-api` skill for endpoint documentation.